Keiko, a web developer on a Team plan, wants Claude to look through documents scattered across her Mac. She tries adding her project repository in Settings > This Mac, and it isn't accepted.

Claude Duet for Mac limits which folders can be added for Claude to search and read. System folders and source code folders can't be added, which rules out her repository. Her home folder can be added, with two exceptions: its Library and hidden files are left out.

Her plan adds one more condition. On Team and Enterprise plans, the organization's computer use setting covers folders too. That setting is off by default, and an Owner or Primary Owner turns it on in Organization settings > Capabilities > Claude Desktop > Computer use.